A trading desk can put Claude to work in four main ways: traders run their analyses inside a sandbox, agents look into execution problems, market-data connectors support answers to cross-asset questions, and dealer runs, broker email and chat get parsed into structured quotes. This list of four front-office trading and execution use cases comes from "The AI Investment Firm", a guide published by Anthropic.